**Q: I built the one-liner research agent from Anthropic's claude-cookbooks. Is there an example of actually deploying it somewhere?**

Yes. The `claude_agent_sdk/hosting/` directory of the claude-cookbooks repository takes the research agent from the notebook `00_The_one_liner_research_agent.ipynb` and deploys it through three tiers:

- Tier 1, in `docker/`, is local Docker / docker-compose.
- Tier 2, in `modal/`, is Modal Sandbox.
- Tier 3, in `kubernetes/`, runs one pod per session on your own Kubernetes cluster.

All three subdirectories sit under `hosting/`, next to the shared `Dockerfile` that defines the agent image. If you want the guided explanation rather than the bare files, walk through the notebook `07_Hosting_the_agent.ipynb`, which gives the full narrative of hosting the agent.